**How much of Managed Agents do you want to host?**

Two levels of hosting your own infrastructure exist for Claude Managed Agents (beta). If the goal is to operate the entire service yourself, the option is self-hosted Claude Managed Agents. If the goal is narrower, with tools executing, files living and network egress happening on infrastructure you control while Anthropic runs the agent, you only need to move off the Anthropic-managed cloud sandboxes. Tool inputs and outputs still reach Anthropic at this narrower level, which is named self-hosted sandboxes.